Tobias runs the back end of a travel server. His airport lookup finds the right matches for partly typed text, but he has been sending them back as a bare JSON array and suspects that the shape is wrong.

For a Model Context Protocol (MCP) server that declares the `completions` capability, the reply to `completion/complete` wraps suggestions in a `completion` object. That object has `values`, the array of suggested values, along with `total` and `hasMore`. In protocol version 2026-07-28 every result also has a `resultType`. When a client has resolved the origin as `JFK` and the user typed "Bar" for the destination, the response looks like this:

```json
{
  "jsonrpc": "2.0",
  "id": 3,
  "result": {
    "resultType": "complete",
    "completion": {
      "values": ["BCN", "BGI"],
      "total": 2,
      "hasMore": false
    },
    "_meta": {
      "io.modelcontextprotocol/serverInfo": {
        "name": "travel-server",
        "version": "1.0.0"
      }
    }
  }
}
```

Tobias moves his array into `completion.values` and adds the other two fields.